Developers at a sheet-music publisher can deploy into their own team namespace and nowhere else. One of them plans to install a transposition-checking agent on Friday with that access and a fresh laptop.

That access falls short for self-hosted Claude Managed Agents on Kubernetes. The install creates namespaces, Roles and a ClusterRoleBinding, so whoever runs it needs cluster-admin rights or the equivalent. The developer should either obtain those rights or pair with someone who holds them.

The laptop needs five tools: `helm`, `kubectl`, `docker buildx`, `openssl` and the `ant` CLI. A database has to be ready as well. It must be PostgreSQL 16 or later, and the cluster must be able to reach it, because the two Helm charts in the release archive don't include one.